`user.tool_confirmation`, `user.custom_tool_result` and `user.tool_result` are the three user events in Claude Managed Agents (beta) that respond to tool calls. The first approves or denies an agent, MCP or custom tool call when a permission policy requires confirmation. The second answers an `agent.custom_tool_use` event once the call is allowed. The third provides `agent_toolset` results and applies only to sessions with `self_hosted` environments, where the SDK helpers and the CLI send it automatically.